**Why a message from another session is waiting for approval**

A Claude Code session that bypasses permission prompts won't pass a message from your other sessions to Claude without your approval, unless the sending session declares that it bypasses prompts too. A session that prompts for permissions works the other way around: messages go straight through, apart from those whose sender declares itself as bypassing, which wait for you. Claude Code follows these rules, barring exceptions such as refusals in some Agent SDK apps, as its inbound default whenever no `crossSessionInbound` value applies.